# How to start using the Agent SDK credit on Claude Pro or Max

The Agent SDK credit is a monthly amount, available from June 15, 2026, that pays for Claude Agent SDK usage on a Claude subscription. These steps cover the individual plans, Pro and Max.

**Step 1: Look up your amount.** The size of the credit follows your plan.

| Plan | Credit per month |
|---|---|
| Pro | $20 |
| Max 5x | $100 |
| Max 20x | $200 |

**Step 2: Claim it once.** The credit is opt-in, and you claim it through your Claude account. You do this a single time. From then on the credit renews by itself every billing cycle, so no monthly reminder to claim again is needed.

**Step 3: Run your Agent SDK work.** Whether you run a Python script built on the SDK, a TypeScript project, or `claude -p` (the non-interactive mode of Claude Code), the usage is taken from the monthly credit ahead of any other source.

**Step 4: Plan around the billing cycle.** At the start of each cycle the credit resets to the plan's amount. Whatever you left unspent is gone, because unused credit never carries into the next cycle. A Max 5x subscriber who spends $30 in one cycle begins the following cycle with $100, not $170. For the same reason, a Pro subscriber cannot skip two cycles in order to build up $60 for a larger job: each cycle offers $20, however little was used earlier.